# How to work through Connector Requests with the Claude API

When members of an organization ask for a directory connector, the Claude API's beta Organization endpoints expose that demand as a Connector Request, addressed by `directory_connector_id`. These steps take one request from review to a decision.

**1. See what is being asked for.** The list of the organization's Connector Requests puts the most recently requested first.

```
GET /v1/organizations/connector_requests
```

**2. Open one request and see who wants it.** The first call below retrieves the request for a single directory connector. The second names the members who asked, newest first, with one entry per request.

```
GET /v1/organizations/connector_requests/{directory_connector_id}
GET /v1/organizations/connector_requests/{directory_connector_id}/requesters
```

**3. Check what the organization already has.** Its Connectors are listed with the most recently added at the top, and any one can be retrieved by ID. A third call shows what each of the organization's RBAC Roles grants for that Connector.

```
GET /v1/organizations/connectors
GET /v1/organizations/connectors/{connector_id}
GET /v1/organizations/connectors/{connector_id}/rbac_roles
```

**4. Decide.** Approving has two effects: the connector is enabled for the organization, and every member waiting on it is approved.

```
POST /v1/organizations/connector_requests/{directory_connector_id}/approve
```

Denying turns down every member who is waiting. Adding `block` to the denial also blocks the connector, after which members can no longer ask for it.

```
POST /v1/organizations/connector_requests/{directory_connector_id}/deny
```

Either decision covers all the members waiting on that directory connector, so step 2 is the place to review who asked before acting.